**I went to add our Foundry API key to `cma-server-upstream` for self-hosted Claude Managed Agents, and our cluster has no Secret by that name. Wrong place?**

The place is right, but the name can differ. On Kubernetes, a self-hosted Claude Managed Agents server that authenticates to Microsoft Foundry with an API key gets it as `ANTHROPIC_FOUNDRY_API_KEY`, which you put in the `cma-server-upstream` Secret. When your server values file contains `earlierNames: true`, that Secret goes by another name, so check for this setting and look up the earlier name.

The variable is the same on Docker Compose: set `ANTHROPIC_FOUNDRY_API_KEY` and pass it to the server in the Compose stack. In both installs, `inference.provider` is `foundry`.